**Q: A teammate and I each built a Claude Code plugin and happened to give them the same name. I have both enabled, and now my hooks don't run. Related?**

Quite possibly. When two enabled plugins in Claude Code share a name, the hooks from their `hooks/hooks.json` files aren't both registered. One plugin's hooks get registered and the other plugin's are left out, which would explain why yours never fire while your teammate's do.

Open `/plugin` in your session to check, because a note there tells you about this situation. The condition is that both plugins are enabled and have the same name, so the conflict needs both of those things to be true.